**Letting an installed Claude artifact app send notifications**

*I'm new to administering Claude Enterprise. We allowed artifacts to be installed as apps, and now someone wants their timer app to show notifications and float above other windows. What controls that?*

The setting you want is App permissions, in Organization settings > Artifacts. It's part of the beta for installing artifacts as apps on Team and Enterprise plans. With it on, an installed app can ask for notifications, keyboard shortcuts, a menu bar or system tray item, and floating over other windows.

App permissions requires Install as app, which you've already enabled. Enterprise plans have App permissions off by default, while Team plans have it on. Running programs and changing files without asking each time fall under a different setting, Full access to the computer.